**Our team keeps its docs in a wiki and lives by shared calendars. What changes in the HR plugin's `/onboarding` skill once those are connected?**

Each connector adds its own steps. With a knowledge base connected (the skill's placeholder is `~~knowledge base`), `/onboarding` tells Claude to link to relevant onboarding docs, team wikis and runbooks, and to pull the team's existing onboarding checklist so it can be customized. With a calendar connected (`~~calendar`), it tells Claude to create Day 1 calendar events and Week 1 meeting invites automatically. Both sets of steps depend on the matching connector being available. The skill ships in the `human-resources` plugin in Anthropic's anthropics/knowledge-work-plugins repository on GitHub.